`OfTool` is the field of `anthropic.ToolUnionParam` that holds a pointer to an `anthropic.ToolParam` in the Anthropic Go SDK. It matters because `Tools` in `anthropic.MessageNewParams` takes `[]anthropic.ToolUnionParam`. Tool definitions for the Claude API, each with `Name`, `Description: anthropic.String(...)` and `InputSchema`, are therefore converted before the request is sent:

```go
tools := make([]anthropic.ToolUnionParam, len(toolParams))
for i, toolParam := range toolParams {
	tools[i] = anthropic.ToolUnionParam{OfTool: &toolParam}
}
```

`toolParams` is the `[]anthropic.ToolParam` slice that lists the definitions.